**Q: What does `prompt-audit` in the `/claude-api` skill give me, and do I need it if I'm already running the cost workflow?**

The `prompt-audit` subcommand examines your prompt surface (prompts, skills and tool descriptions) against its pattern tables for dated prompt text. It produces a report and a proposed diff.

It isn't an alternative to `/claude-api cost-optimize`. That workflow is the holistic pass over request shape, caching, loop structure, output, batching, effort and model, and it runs the audit as one of its input-token levers, folding the report and diff into its own deliverables. You can skip the audit when the prompt surface is small and was recently audited. Otherwise run it, since prompts written for an older Claude model make a newer one over-work.